A 400 from a project-filtered Compliance API remote session listing can mean that one of the projects does not have `is_coordinated` set to true, or that the projects together contain over 5,000 sessions. Filtering by project has further conditions: the request covers exactly one organization, names no more than 10 projects, and does not also use the owning-user filter `user_ids[]`. These rules belong to `project_ids[]` on `GET /v1/compliance/apps/sessions/remote`, which lists Cowork sessions running in Anthropic-managed cloud environments.